An online furniture shop gives its agent a home-built action for changing product prices. The PHP handler executes the change as soon as the agent asks for it, every time, and then reports the outcome. The developer suspects that some of those requests should have waited or not run at all.

In Claude Managed Agents, an action that your own code runs is a custom tool, and each request for it arrives as an `agent.custom_tool_use` event. The event carries an `evaluated_permission`, which the handler must check before doing any work. A value of `ask` means the call must be confirmed first, and only then may the tool run. A value of `deny` means the handler leaves the call alone: it never runs the tool and never answers the event, so no `user.custom_tool_result` is sent for it.